Kindora Funder Discovery is a plugin listed on the Claude marketplace under the tagline "Find funders who support causes like yours." It is aimed at nonprofit leaders who are looking for funders of causes similar to their own. The listing describes the plugin's role as making funder research "a native part of your AI workflow," with that research done directly from Claude.